Where in a Python program does OpenTelemetry setup belong if `client.messages.create(...)` calls to the Claude API should show up as spans? It belongs ahead of the earliest call that should be traced. The client from the Anthropic Python SDK can stay as plain `Anthropic()`, with no tracing option passed. What makes the calls traceable is an OpenTelemetry tracer provider, registered through `trace.set_tracer_provider(provider)`.

```python
from anthropic import Anthropic
from opentelemetry import trace
from opentelemetry.sdk.trace import TracerProvider
from opentelemetry.sdk.trace.export import ConsoleSpanExporter, SimpleSpanProcessor

provider = TracerProvider()
provider.add_span_processor(SimpleSpanProcessor(ConsoleSpanExporter()))
trace.set_tracer_provider(provider)  # before the call below

message = Anthropic().messages.create(
    model="claude-opus-5-6",
    max_tokens=1024,
    messages=[{"role": "user", "content": "Name three rivers"}],
)
```